While tidying a Compose file for a cemetery's plot-records lookup, a developer is tempted to swap `localhost` for a service name and drop a networking line he doesn't recognize. Both are part of the working setup he copied.

It comes from the quickstart for MCP tunnels, a research preview on Claude Platform through which Claude calls a private MCP server. The tunnel stack is two containers, the proxy (`mcp-proxy`) and `cloudflared`, and the quickstart configures the second one as follows:

```yaml
  cloudflared:
    command: tunnel --no-autoupdate run --url http://localhost:8080
    network_mode: "service:mcp-proxy"
```

The `network_mode` value refers to the proxy service, and the `--url` flag targets `http://localhost:8080`. That port is the same one the proxy listens on according to its config:

```yaml
listen_addr: ":8080"
```

To reproduce the quickstart, he keeps the command, the network mode and the matching 8080 as they are.